A latent size of 30, two layers, the `"nb"` gene likelihood and a maximum of 300 epochs are the settings given for training a system-aware model on cross-system data in Anthropic's bio-research plugin.

```python
model = scvi.model.SCVI(adata, n_latent=30, n_layers=2, gene_likelihood="nb")
model.train(max_epochs=300)
```

The values come from Step 3 of the basic sysVI workflow in the plugin's scvi-tools skill, where they are passed to the standard SCVI class.